Several times a day, an open-source maintainer named Oskar copies a diff into a chat for review and then opens another tab to see whether the builds passed. He would rather hand over a link.

The code-review skill in Anthropic's Engineering plugin, from anthropics/knowledge-work-plugins, has instructions for this that apply when a source control connector is connected. The skill refers to that connector by the placeholder `~~source control`. With it connected, the skill tells Claude to do two extra things: pull the pull request (PR) diff automatically from the URL, and check CI status and test results.

Once his source control tool is connected, Oskar supplies the URL:

```
/code-review <PR URL or file path>
```

Without the connector, the skill still works in standalone mode, and it points to `CONNECTORS.md` for checking which tools are connected.